**How to configure individual tools on an `anthropic_beta_agent`**

These steps adjust the tools of a Claude Managed Agents agent that is defined with the `anthropic_beta_agent` resource of the Anthropic Terraform provider (public beta).

1. **Add an entry to `tools`.** An entry uses one of three optional blocks: `agent_toolset_20260401`, `custom` or `mcp_toolset`. The per-tool settings covered here live in `agent_toolset_20260401`.
2. **Choose between shared and individual settings.** The toolset block has two optional attributes. `default_config` is the default configuration applied to every tool in the set, and `configs` is a list of overrides for particular tools. Both can be left out, as in `agent_toolset_20260401 = {}`.
3. **Name the tool to override.** `configs` accepts blocks for eight tools: `bash`, `edit`, `glob`, `grep`, `read`, `web_fetch`, `web_search` and `write`.
4. **Set `enabled` where needed.** On the `bash` and `edit` blocks, this optional Boolean determines whether the tool is enabled and available to Claude. It overrides the setting in `default_config`.

The following agent turns `bash` off and explicitly keeps `edit` on:

```terraform
resource "anthropic_beta_agent" "example_beta_agent" {
  model = { id = "claude-opus-5-5" }
  name  = "My First Agent"
  tools = [{
    agent_toolset_20260401 = {
      configs = [
        { bash = { enabled = false } },
        { edit = { enabled = true } },
      ]
    }
  }]
}
```

Because a tool's own `enabled` value takes priority, these two results hold even if a `default_config` with a different setting is added to the toolset later. The other six tools have no override in this configuration.